**The workspace ID is already in the URL, so the AWS rate limits request has no workspace header, right?**

Anthropic's example has both. For List Workspace Rate Limits, a beta Claude API endpoint, the example request on Claude Platform on AWS puts `$WORKSPACE_ID` in the path and also sends this header:

```bash
-H "anthropic-workspace-id: $ANTHROPIC_AWS_WORKSPACE_ID"
```

The two use different variables. `$WORKSPACE_ID` fills the `workspace_id` path parameter in `/v1/organizations/workspaces/$WORKSPACE_ID/rate_limits`, the workspace whose limits are listed, while the `anthropic-workspace-id` header takes its value from `$ANTHROPIC_AWS_WORKSPACE_ID`. Set both when you follow the AWS pattern. Of the three example requests, only the AWS one carries this header; the `api.anthropic.com` and Google Cloud (Anthropic managed) examples do not.